**Q: I'm new to the Zoom Meeting SDK for Web, and I assumed the UI customization options are the same however you load the SDK. Is that right?**

No, the options depend on the view type. The Component View UI customization reference in the Zoom plugin for Claude (anthropics/knowledge-work-plugins) makes confirming the view type the first step in any web UI customization question, because the available options differ between the two views.

You can tell them apart by how the SDK is loaded and which API your code calls:

- **Component View** comes from npm and uses `ZoomMtgEmbedded.createClient()`.
- **Client View** comes from a CDN and uses `ZoomMtg.*`.

Check which one your app uses before looking for a way to hide meeting info or change buttons.